How does a Go program that drives Claude's tool use by hand know it is finished? One way is the stop reason: when a response is neither paused (`anthropic.StopReasonPauseTurn`) nor asking for tools (`anthropic.StopReasonToolUse`), the loop ends. Rarely, a response stops with `tool_use` but holds no tool call, which leaves no results to return. Instead of appending an empty user message, the loop exits on a length test of the slice that collects tool results:

```go
if len(toolResults) == 0 {
    break
}
messages = append(messages, anthropic.NewUserMessage(toolResults...))
```